**Worked example: a Claude Science funnel from activity summaries**

An administrator at an organization on a Claude Enterprise plan wants to compare how many people are entitled to Claude Science with how many use it. She has an API key with the `read:analytics` scope and calls the Claude API's Get Activity Summaries endpoint, using curl's `-G` flag so that `starting_date` goes into the query string:

```bash
curl -G https://api.anthropic.com/v1/organizations/analytics/summaries \
    -H 'anthropic-version: 2026-10-21' \
    -H "Authorization: Bearer $ANTHROPIC_API_KEY" \
    -d 'starting_date=2026-09-01'
```

Suppose one day's entry contains these illustrative values:

```json
{
  "science_entitled_user_count": 200,
  "science_monthly_active_user_count": 120,
  "science_weekly_active_user_count": 70,
  "science_daily_active_user_count": 30
}
```

The top of the funnel is `science_entitled_user_count`: 200 users held a Claude Science seat entitlement (per-seat RBAC, or role-based access control) when the daily snapshot was taken. That number is independent of the org-level Claude Science toggle, so it does not tell her whether the toggle is on. Below it are the activity counts: 120 users in the 30-day rolling window, 70 in the 7-day rolling window and 30 on the requested day.

She next tries the same funnel for one team by adding `filter[]=rbac_group_id:{id}`. Now `science_entitled_user_count` is null. Entitlement exists at the organization level and has no per-group equivalent, so a group-scoped response provides no funnel top.

Had the per-product breakdown not been enabled for her organization, all four `science_` fields would have been omitted from the response, the entitlement count and the three activity counts alike.